**Q: Sign-in fails in Claude Code with "Incompatible auth server: does not support dynamic client registration." Dead end?**

There is a route forward: use pre-configured OAuth credentials. That is the recommended step for two Claude Code messages:

```
This service doesn't accept sign-ins from Claude Code
Incompatible auth server: does not support dynamic client registration
```

The second message gives a technical reason. Dynamic client registration is the OAuth mechanism that lets a client register itself with an authorization server, and this server does not support it. The first message says in plainer terms that the service refuses sign-ins from Claude Code. Whichever wording you see, look to the Claude Code instructions on using pre-configured OAuth credentials.